Apache 2.0 is the license required for official Model Context Protocol (MCP) extensions under SEP-2133, the extensions proposal created 2025-01-21. The requirement is a MUST: every official extension, meaning an optional addition to the specification that MCP maintainers maintain, has to be available under that license. SEP-2133 has Final status and is preserved as a record of the design as accepted, with the current specification holding the authoritative requirements.